**Questions and Answers on Fundraise Up for Organizations**

*What does Fundraise Up say the plugin does?*
According to its Claude marketplace listing, Fundraise Up for Organizations links an AI assistant to the fundraising data of the user's organization. The stated purpose is to let people explore results, understand donors and spot opportunities without spreadsheet exports or switching between dashboards.

*Can it report on AI's own part in fundraising?*
Fundraise Up claims two abilities in this area. The plugin can measure the contribution of Fundraise Up's AI features, and it can follow donations that AI assistants made or referred.

*How many tools does it provide?*
The plugin has 24 tools. Three are search tools, named `search_campaigns`, `search_designations` and `search_subaccounts`. Each of the remaining 21 has a name beginning with `get_`.

*Which of those are the insights tools?*
Ten of the `get_` tools carry the prefix `get_insights_`. In alphabetical order they are `get_insights_agentic_giving`, `get_insights_breakdown`, `get_insights_day_time`, `get_insights_elements`, `get_insights_fundraisers`, `get_insights_performance`, `get_insights_retention`, `get_insights_timeseries`, `get_insights_url` and `get_insights_utm`.

*How large is the insights group relative to the whole set?*
With ten of the 24 tools, the insights group accounts for just under half of the 21 `get_` tools in Fundraise Up for Organizations, and it has more than three times as many members as the search group.